An inventory-reconciliation agent for a furniture warehouse runs on Claude Opus 4.6 with adaptive thinking. Its developer wants three things: no reasoning text cluttering the logs, a firm cap on each reply, and a rough spending target for the full multi-step job. So far she strips text by hand and counts tokens in a wrapper.

The Claude API has a separate control for each goal. Setting `display` to `"omitted"` inside `thinking` leaves the thinking blocks without text; it doesn't alter billing. Setting `max_tokens` puts a hard limit on output, thinking and text combined, for one request. A task budget gives a target for a whole agent loop.

```json
{
  "max_tokens": 16000,
  "thinking": {"type": "adaptive", "display": "omitted"}
}
```

The explicit `display` value matters here because Claude Opus 4.6 defaults to `"summarized"`.